`body: false` in the `injection_location` of a Claude Managed Agents `environment_variable` vault credential leaves request bodies exactly as the sandbox wrote them, and `header: false` does the same for headers. The opaque placeholder that stands in for the secret is neither substituted nor stripped in a disabled location, so the third party receives that literal string. If a header-only credential is used with an API that reads its key from a form or JSON body field, the service rejects the request with its own authentication error.